**Arguments that appear nowhere in the prompt**

Neither a city nor a temperature unit is in the message "What's the weather?". Claude, and particularly a Claude Sonnet model such as Claude Sonnet 5.6, might still guess both when a `get_weather` tool requires `location`:

```json
{ "location": "New York, NY", "unit": "fahrenheit" }
```

In a Claude API response, this object is the `input` field. Next to it sit the tool's `name`, an `id` such as `toolu_01A09q90qw90lq917835lq9`, and `"type": "tool_use"`. Together those four fields make up a `tool_use` block.